**Knowing when Claude has finished using tools**

An application that gives Claude several tools on Google Cloud's Vertex AI needs a way to tell an intermediate response from the finished one, because a single question can lead to several tool requests in a row. The test is whether the response asks for a tool. A response with a tool request means the server should run that function and go back to Claude, while a response without one is the answer for the user. Repeating this check until the requests stop is the job of a conversation loop.